**Sizing check for a multiagent session in Claude Managed Agents: one agent has 300 skills, another has 280, and 100 of those are the same skills. Am I over the limit?**

You are under it. Claude Managed Agents (beta) supports up to 500 skills per session, and the count is the deduplicated set across every agent in that session. A skill attached to both agents counts once, so your total is 300 + 280 − 100 = 480.

Without the overlap, the same two agents would add up to 580 and exceed the limit, even though each has fewer than 500, because the cap belongs to the session and not to the individual agent. Also note that mounting more skills makes the session's sandbox slower to start.